**Thinking ahead to day 90: certificate lifetimes in a manual MCP tunnel**

A manual install of the Helm chart for MCP tunnels (Claude Platform, research preview) starts two clocks. The standard `openssl` commands give the self-signed CA, `/CN=mcp-tunnel-ca`, a validity of 3650 days. The server certificate it signs, `/CN=${TUNNEL_DOMAIN}`, gets 90 days. Both use RSA 2048 keys.

Nothing in the cluster watches the shorter clock for you. Setting `setup.enabled: false` stops the setup component from running, ends all API calls from the chart, and leaves out the cert-renew CronJob. When renewal time comes, you sign a fresh server certificate, and that takes the CA's private key. A team that treats `data/ca.key` as a throwaway install artifact loses the means to do so, which is why the key goes into durable, secure storage.

The signing command shows what a server certificate depends on:

```bash
openssl x509 -req -in /tmp/server.csr \
  -CA data/ca.crt -CAkey data/ca.key -CAcreateserial \
  -out data/tls.crt -days 90 \
  -extfile data/tls.ext
```

Besides the request and the CA files, it reads `data/tls.ext`, which has three lines:

```
subjectAltName = DNS:${TUNNEL_DOMAIN},DNS:*.${TUNNEL_DOMAIN}
authorityKeyIdentifier = keyid,issuer
extendedKeyUsage = serverAuth
```

The `${TUNNEL_DOMAIN}` variable is expanded by the shell when the file is written. Passing extensions with `-extfile` keeps the command usable on OpenSSL 1.1.x, whereas `-copy_extensions` requires OpenSSL 3.0 or later. That matters if the machine used at renewal runs an older version than the one used at install.

The chart finds the certificate and its key in the Secret named by `external.serverCertSecretName`. That name is yours to choose, while the keys inside must be exactly `tls.crt` and `tls.key`.